**Manager asked what "investigating" a flagged agent involves. Short version?**

*We run self-hosted Claude Managed Agents with risk detection.*

The goal is to see what happened and stop it from happening again. The work goes like this:

1. Open the agent's findings, which are grouped by session.
2. Read the finding and check its transcript evidence.
3. Optionally pause the agent. A pause stops running sessions, blocks new ones, and ends all its sessions' sandboxes, which resuming doesn't restore.
4. Apply the fix, by hand or with Claude Code.
5. Update existing sessions, since they keep their original tools, along with coordinators and clients that pin the old version.

If you paused the agent, resume it at the end.